Permission rules in the Claude VS Code extension control Claude's lookups of recent terminal commands and open tabs. One use is to have Claude ask for approval before each lookup in any mode, which includes Auto, the default, where it otherwise might not ask. The other use is to turn access off, either for recent terminal commands, for open tabs, or for both. Anthropic described these options on December 13, 2026.